A system prompt can be given to the Claude API from C# in two forms: as a single string, or as a list of text blocks. For the block form, use plain `TextBlockParam`; a dedicated class called `SystemTextBlockParam` does not exist in the SDK. Both forms are accepted because the request's `System` property takes the union type `MessageCreateParamsSystem?`.

```csharp
// As a string
System = "You are a concise assistant.",

// As blocks
System = new List<TextBlockParam> {
    new() { Text = "You are a concise assistant." },
},
```